Code in a true-crime newsletter's drafting pipeline grabs each response's content and sends it straight to the editor's queue, assuming a draft is always there. It never looks at why the response ended. A second module holds retry logic that someone wrote against an earlier preview of fallbacks.

Moving to a newer Claude model with `/claude-api migrate` addresses both spots. This subcommand of the `claude-api` Agent Skill, bundled with Claude Code, includes refusal handling. It adds a check for the value that marks a refused request and places that check before the code reads response content:

```text
stop_reason: "refusal"
```

It also updates fallback code that was written against earlier preview shapes, such as the pipeline's retry module. To cover both modules in one pass, the developer runs:

```text
/claude-api migrate this project to the latest Claude Opus model
```